**Design note: permission tiers for a gateway in front of the Claude Files and Skills APIs**

Our internal gateway forwards requests to the Claude API and sorts callers into three tiers by HTTP method. The Files API and the Skills API divide cleanly along those lines.

*Viewer tier: `GET` only.* For files, this admits three operations: ListFiles on `/v1/files`, GetFile on `/v1/files/{file_id}` and DownloadFile on `/v1/files/{file_id}/content`. GetFile yields metadata while DownloadFile yields the content, so a rule that should expose only listings and metadata has to exclude the `/content` path explicitly. For skills, the tier admits ListSkills, GetSkill, ListVersions and GetVersion.

*Publisher tier: adds `POST`.* The Skills API takes `POST` on its two collection paths, each of which also serves a listing under `GET`. On `/v1/skills`, `POST` is CreateSkill beside ListSkills. On `/v1/skills/{skill_id}/versions`, `POST` is CreateVersion beside ListVersions. A team that should ship new versions of existing skills without creating new skills gets `POST` on the second path only. File uploads are `POST /v1/files`.

*Maintainer tier: adds `DELETE`.* Three operations land here. DeleteFile removes a file through `DELETE /v1/files/{file_id}`. DeleteSkill and DeleteVersion remove a skill and one skill version respectively.

*Coverage check.* The Skills API has eight endpoints under `/v1/skills`, half for skills (CreateSkill, ListSkills, GetSkill, DeleteSkill) and half for versions (CreateVersion, ListVersions, GetVersion, DeleteVersion). The tiers account for all of them: four reads, two creates and two deletes. One matching hazard remains. GetFile and DeleteFile share the path `/v1/files/{file_id}`, so rules must compare the method as well as the path.